The alts-brief skill in Anthropic's Claude for Financial Advisors plugin tells Claude how to write each dispatch to a `source-extract` subagent. Claude finds the platform's tool names in its own tool list or through a `ToolSearch` by the platform's name, then passes every name found exactly and in full, because a read calls only the tools it is named. If none are found, the dispatch says so and is still sent. Each dispatch also includes the household identity, the one system to query, the step's field schema and the step's time window.